Risk detection alerts on self-hosted Claude Managed Agents are enabled in four stages, in this order:

1. Upgrade every server to a release that includes risk detection.
2. Set up email on the server, which is done once.
3. Send test emails, one to each recipient.
4. Turn on risk detection for your agents.

The alerts are emails about paused agents and about new high-risk sessions found by a daily check.